An equals sign or a newline in a filter driver's name in the repository's `.git/config` can make worktree creation fail in Claude Code. Giving that driver a different name, or deleting it from the file, lets the next attempt get past this check. Claude Code describes the condition with the message `The repository git config defines a filter driver whose name cannot be neutralized (contains "=" or a newline)`.